Sofia, a QA lead, wants one shell command that has Claude run the tests in the background and writes everything Claude said to a log, in order. Her first attempt captured only the final message.

In Claude Code's non-interactive mode, `claude -p`, background work can start another turn. With JSON output, `result` then contains only the last turn's text, and the `earlier_results` array (Claude Code v2.1.353 or later) holds the earlier answers, oldest first. Piping the output to jq prints both:

```bash
claude -p "Run the test suite in the background and report the result" \
  --allowedTools "Bash" \
  --output-format json \
 | jq -r '.earlier_results[]?, .result'
```

The filter prints the earlier answers first and the last turn's text after them. The array is present only when Claude answered in an earlier turn.